`cache_control` takes effect on shorter prompts with Claude Haiku 5.5 than it did with Claude Haiku 4.5. The minimum cacheable prompt length dropped from 4,096 tokens on the older model to 512 tokens on the newer one. Any prompt that sets `cache_control` and falls between those two lengths is therefore cached on Claude Haiku 5.5. Developers don't need to change code to get this.